After an Owner restores the budget, for example by raising a spend limit or adding usage credits, you can get the review that Code Review in Claude Code skipped on a pull request. The request is an ordinary comment command with the same conditions as any other, so it has to come from someone with write access. That person comments:

```
@claude review
```